An MCP server that Claude Code uses on your laptop can be absent from a Claude Desktop SSH session because Desktop didn't transfer its definition. To bring it over, add the server to the matching file on the remote machine, install the command it runs on that machine, and open a new session afterwards. This applies to servers defined in `~/.claude.json` or in a project's `.mcp.json`, neither of which Desktop copies from your computer.